Marisol runs a dog grooming salon and does most of her business writing in Claude. She wants to prepare a document that a customer can sign electronically, and she would like to avoid switching to another window to build it. Jotform Sign, a plugin listed in the Claude marketplace, covers this. Its listing describes it as a way to "Create, share, and edit e-signature documents right inside Claude." An e-signature document is one that people sign electronically. Marisol can open the Jotform Sign page in the Claude marketplace and select Add to Claude. From then on, making the document, sharing it and changing it later can all happen inside Claude.